Connectivity on an island ferry comes and goes. The onboard maintenance logger finishes an engine check for its agent, fails to deliver the answer, and gives up after a few quick attempts.

Two layers of retry cover this in Anthropic's Python reference loop for Claude Managed Agents (Python 3.11+, `anthropic` 2.19.0+). The SDK client gets `max_retries=10`, and a `send` helper around it tries again every 10 seconds, with no attempt limit, on 408, 409, 429 and 5xx errors.

```python
sessions = AsyncAnthropic(max_retries=10).beta.sessions

async def send(event) -> None:
    while True:
        try:
            await sessions.events.send(session.id, events=[event])
            return
        except APIError as error:
            status = getattr(error, "status_code", None) or 500
            if status in (401, 403):
                raise
            if status < 500 and status not in (408, 409, 429):
                print(f"Send refused, so dropping it: {error}")
                return
            await asyncio.sleep(10)
```

The `or 500` fallback makes an `APIError` with no status code retryable. Statuses 401 and 403 are raised, and other refusals are dropped.